**Q: I used to switch MCP servers on and off in Claude Code by @-mentioning them. It stopped working. Is this a bug?**

It isn't a bug. Claude Code 2.1.6, released January 13, 2026, deliberately removed the ability to @-mention MCP servers to enable or disable them.

The replacement given for it was the `/mcp enable` command, followed by the server's name:

```
/mcp enable <name>
```

Replace `<name>` with the name of the MCP server you want to turn on. Any guide or habit that relies on typing `@` and a server name to toggle that server describes Claude Code as it behaved before version 2.1.6.